The Rust Analyzer LSP plugin integrates the official Rust language server with Claude Code, and its marketplace listing names three installation routes: rustup, Homebrew, or the user's package manager. Once installation is complete, the plugin activates automatically when the user is working with Rust files.